An amateur astronomer wrote a stargazing planner whose sky-lookup tool description ends with "current time:" followed by the clock value. The system prompt and chat history are sent unchanged, yet every Claude API request is billed as if nothing had been seen before.

The cause is how Claude's prompt cache matches requests. It is a byte-exact prefix match, and it runs through the request in a fixed order: tools first, then the system prompt, then messages. A difference at any point invalidates everything that follows. The timestamp sits in `tools`, the earliest position, so the system prompt and all messages lose their match too, and each request becomes a full cache write.

A queue position or any other per-request value ahead of the stable prefix does the same damage. The planner should keep the tool definition fixed and put the time at the end of the newest user turn.